Claude Desktop version 4 or later, used with Claude for Government, opens to a home screen with a single message box, and there is no mode to choose. You type what you need into that box. Versions before 4 worked differently: the user had to pick between Chat, which was for questions, and Cowork, which was for work in their folders.